**Max effort with no thinking on Claude Opus 5: possible?**

*My config UI has a thinking toggle and an effort dropdown that work independently. Are all combinations valid for Claude Opus 5 in the Claude API?*

Two combinations fail. Claude Opus 5 accepts `thinking: { type: "disabled" }` only when `output_config.effort` is `high` or lower, meaning `low`, `medium` or `high`. Pairing disabled thinking with `xhigh` or `max` returns a 400 error.

```typescript
// TypeScript request fields for Claude Opus 5
// Accepted
thinking: { type: "disabled" },
output_config: { effort: "high" },

// Returns a 400
thinking: { type: "disabled" },
output_config: { effort: "max" },
```

Grey out `xhigh` and `max` when the toggle is off. This allowance does not extend to Claude Opus 5.5, Claude Opus 5.6 or Claude Sonnet 5.6, where `disabled` returns a 400 at every effort.